**Q: Any real numbers on what batching saves for an eval run?**

Claude Academy's example eval for Meridian, a fictional consultancy, had 50 cases. As of August 2026, one pass through those cases cost the following on each model:

| Model | Standard price | Batch API price |
|---|---|---|
| Claude Haiku 4.5 | $0.0468 | $0.0234 |
| Claude Sonnet 5 | $0.1301 | $0.0650 |
| Claude Opus 5 | $0.3432 | $0.1716 |

The Batch API runs requests for half the usual price for input and output tokens, and you collect the answers later, usually within the hour. These figures came from that one eval run at August 2026 prices, so check today's prices when estimating your own suite.